**Computer use without a beta header**

A developer starting a new computer use project may want one tool version that skips beta headers and suits Claude Opus 5.6, Claude Sonnet 5.6, Claude Fable 5.2 and Claude Mythos 5.2. The two 5.6 models refuse the earlier tools even on Amazon Bedrock, and those earlier tools, `computer_20251124` and older, remain beta on all five Claude platforms. The GA version that fits is `computer_toolset_20260801`, which the two 5.2 models accept on any platform offering computer use.